Two releases are involved when you undo an upgrade of self-hosted Claude Managed Agents: the one now running and the older target. If the server has workload authorization grants (beta) and `wag` credentials, you need the complete procedure before you begin. Look for it on the departing side, in the documentation inside the archive of the release that the server is leaving.